A trial-forecast report needs its simulation written up to publication grade: the chained stages and their mathematics, each parameter tied to the evidence that anchors it, the standard forecast figures, and summary statistics. In the Clinical Trial Forecast skill from the anthropics/life-sciences GitHub repository, this write-up happens after the Monte Carlo simulation has been accepted. Claude does it in the role of a quantitative scientist, following the prompt file `clinical-trial-forecast/prompts/sim_finalize.md`.